A product manager at a small software firm is asked on short notice to size up a rival, covering what it sells, where it stands and where it is heading. She has been trying out the research-agent demo in Anthropic's GitHub repository anthropics/claude-agent-sdk-demos, a multi-agent research system in which a Lead Agent delegates work to specialized subagents. The demo includes a slash command for her job: `/competitive-analysis <company>`, which performs a comprehensive competitive analysis on a company or product. She types the command followed by the rival's name. When she wants to see what the command instructs the agent to do, she opens its definition, the file `research-agent/.claude/commands/competitive-analysis.md` in the repository.